Compaction at a token threshold is a beta Claude API feature in which the API chooses when to summarize older turns. The developer adds one parameter to ordinary requests to set a trigger, and compaction occurs when input tokens reach it. Afterward the developer appends the response as usual. Everything that came before the compaction block, which holds the summary, is dropped by the API.